**Our pipeline authenticates with a federation profile that lacks `org:admin`. What will plans do when someone removes things by hand?**

That depends on what was removed. Normally, when an object is deleted or archived outside Terraform, the Anthropic Terraform provider's next plan warns that the object is gone and proposes to create it again.

Three kinds of object behave differently under your credential: service accounts, workspace service accounts, and federation resources. For those, a federation profile or a login without the `org:admin` OAuth scope gets an error instead of the warning. Expect your pipeline's plan to propose re-creating a deleted skill, for example, but to fail on an archived service account.